Kenji maintains a plugin-friendly library and is tempted, during a port, to replace a lookup of handler functions by type with a tidy `switch` statement. He sees it as a matter of taste.

The run1-toml difference report in Anthropic's code-migration-kit-with-claude-code reviewed that move in the TypeScript port of toml 0.10.2's `encoder.py`. The `dump_funcs` dispatch table is keyed by type, and subclasses mutate it. Translation A, following the rulebook, kept it as a `Map<string|Function, DumpFunc>`. Translation B, the scratch baseline, restructured it into a `switch` in `dumpValue`.

The report ruled "rulebook right". B's restructure forced it to delete `TomlNumpyEncoder` and to weaken `TomlPreserveCommentEncoder` to duck typing, so that any leaf object with a `dump` function was misclassified as a comment. The report took this as demonstrating that the table is structural, not stylistic. Kenji should check whether his subclasses register handlers in his table.